The night before launch, a senior engineer at an online retailer is reviewing a colleague's Zoom Phone integration. It has a calling panel inside the support web app and an endpoint that receives call events, and he wants a short list of protections to check.

The `build-zoom-phone-integration` skill in the partner-built Zoom plugin, kept in Anthropic's knowledge-work-plugins repository, ends its seven-step lifecycle pattern with hardening security. It names three measures: origin validation, webhook signature validation and least-privilege scopes. His review can take them one at a time, confirming that origins are validated, that webhook signatures are validated, and that the OAuth app's scopes are no broader than the integration needs. The skill chains to the plugin's webhooks skill for event delivery and signature validation, and to its oauth skill for OAuth setup and token lifecycle.